**Where did the copied text go?**

A consultant runs Claude Code on a Mac, a Linux desktop, a Windows laptop and remote servers, and wants to know how a dragged selection reaches the clipboard on each. In fullscreen rendering, a research preview, Claude Code picks the path by setup. Local sessions run a native tool:

- macOS: `pbcopy`
- Linux: `wl-copy` on Wayland, or `xclip` or `xsel` on X11, whichever is installed
- Windows and WSL: PowerShell `Set-Clipboard`

On Linux both the clipboard and the PRIMARY selection are written, so middle-click paste works. Inside tmux the text also goes to the tmux paste buffer. Over SSH, Claude Code falls back to OSC 52 escape sequences, which some terminals block by default. A toast, a brief on-screen notice, appears after each copy and names the path used.